# Comparing Four Audiences for a Problem-Selection Plan

The scientific-problem-selection meta-framework (Skill 9 of a skill in Anthropic's bio-research plugin) produces planning documents through Skills 1-8 and then advises which ones to use for each audience. The table compares four settings.

| Output | Grant or fellowship application | Thesis committee meeting | Lab meeting | Collaborator conversation |
|---|---|---|---|---|
| Integration (Skill 8) | Start with the Integrated Plan | Present the 3-slide deck | Use the elevator pitch | Share the 1-page summary |
| Ideation (Skill 1) | Include specific aims | Not listed | Not listed | Not listed |
| Risk (Skill 2) | Show risk mitigation | Discuss risk mitigation | Not listed | Show the risk mitigation plan |
| Impact (Skill 3) | Demonstrate impact | Not listed | Not listed | Discuss impact potential |
| Parameters (Skill 4) | Not listed | Show parameter flexibility | Get input on parameter strategy | Highlight where their expertise fits |
| Decision Tree (Skill 5) | Draw the timeline | Walk through the tree | Show updates | Not listed |
| Adversity (Skill 6) | Not listed | Not listed | Discuss the latest adversity and response | Not listed |

All four settings draw on Skill 8, but each uses a different item from it. Risk mitigation appears for funders, committees and collaborators, and it is absent from the advice for lab meetings. Among these four settings, the lab meeting is the only one that calls on Skill 6, and the grant or fellowship application is the only one that calls on Skill 1. Skill 4 serves a different purpose in each of the three settings that use it: showing flexibility, gathering input and locating a collaborator's role.